Real-world accounts of putting Model Context Protocol (MCP) and Claude Code to work are the subject of an on-demand session that pairs a customer executive with two Anthropic staff members. The customer side is represented by Sentry's David Cramer, the company's CPO and Co-founder, while Anthropic is represented by Ilana Nathans (GTM team) and Jeremy Hadfield (Applied AI). Viewers can find it on claude.com under the title "Building with MCP and Claude Code: Sentry's 0 to 1 Story."